Yuki is writing input validation for a Model Context Protocol (MCP) server that suggests values while people type. She has to decide which missing pieces make an incoming suggestion request malformed and which ones she should tolerate.

Such requests use the `completion/complete` method, and their parameters follow `CompleteRequestParams`. In MCP schema version 2026-07-28, three parameters are required:

- `_meta` is a `RequestMetaObject`.
- `ref` is a `PromptReference` or a `ResourceTemplateReference`.
- `argument` is an object with the strings `name` and `value`.

The fourth parameter, `context`, is optional and supplies additional context for completions. Yuki's validator should therefore accept a request that has no `context`, while one that lacks `_meta`, `ref` or `argument` does not match the schema. She takes care with `_meta`: it is optional on content types such as `TextContent`, but required here.